# Troubleshooting: 400 errors after switching to Claude Fable 5.2

**Symptom.** An application worked with the model ID `claude-fable-5-1`. After the ID was changed to `claude-fable-5-2`, some requests fail with HTTP 400. Two breaking changes are worth checking.

**Cause 1: the request declares the earlier computer use tool.** Look for `computer_20251124` in your tool definitions. Claude Fable 5.2 rejects that tool with a 400 error on all platforms other than Amazon Bedrock. If you run on the Claude API, Claude Platform on AWS, Google Cloud, or Microsoft Foundry, declare the computer use toolset, `computer_toolset_20260801`, in its place.

**Cause 2: the conversation history was edited.** This failure carries the message `The block is bound to a different conversation`. It comes from the prefix check, which verifies that everything preceding a thinking block is the same as when the model wrote the block. On Claude Fable 5.2, a request that doesn't pass is refused with a 400. If your code constructs `messages` itself, run the prefix check test in the Claude Fable 5.2 migration guide to find out whether it edits history. Code is unaffected when it keeps `system` and `tools` constant, only appends to `messages`, and returns each assistant turn exactly as received.

**A related problem with no error.** Clearing the 400s doesn't show that reasoning survives a change of model. Thinking blocks from Claude Fable 5.2 are unreadable to most models, and switching back to Claude Fable 5.1 drops them silently. If a router or fallback moves conversations between models, check which of its switches preserve the reasoning.